**Q: I was about to wrap every Claude call in my own tracing spans. Does the Anthropic C# SDK really have nothing built in?**

It has had tracing built in since version 12.56.0 (2026-10-14), which added native support for OpenTelemetry tracing. To receive the SDK's spans, add this source to your tracer provider, including the trailing asterisk:

```
com.anthropic.sdk.csharp*
```

There are two ways to switch the tracing off. In code, initialize the client with `OpenTelemetry = false`. Outside the code, set an environment variable:

```
ANTHROPIC_OPEN_TELEMETRY=false
```

Either method disables it, so you need only one. If you are on a version of the C# SDK older than 12.56.0, upgrade first, because the native OpenTelemetry support arrived in that release.